A startup founder is handing a revenue projection to an investor, who wants to tell at a glance which numbers were typed in, which are calculated and which come from somewhere else.

Anthropic's xlsx skill, in the anthropics/skills repository, sets a color code for financial models. It applies unless the user says otherwise or the existing file already does something else:

- blue text (`0,0,255`) for hardcoded inputs and scenario levers
- black for formulas
- green (`0,128,0`) for links to another sheet
- red (`255,0,0`) for links to another file
- yellow fill (`255,255,0`) for key assumptions and cells the user should fill in

In the founder's projection, a typed growth rate would be blue, a calculated total black, and a figure drawn from a separate costs tab green. If the founder's workbook already had its own scheme, that scheme would take precedence.